Imagine a workload that knows the IDs of two service accounts and exchanges its JWT through Workload Identity Federation on Claude Platform. It cannot choose between the accounts by editing its request. The optional `service_account_id` field, like the `ANTHROPIC_SERVICE_ACCOUNT_ID` variable read by the Anthropic SDK, has only one valid value when present: the `svac_...` ID of the account that the rule targets. The OAuth scope shown in the response's `scope` string comes from the same place. Both are decided by the matched federation rule, the one named by its `fdrl_...` ID.